**Why would ordinary visitors get a broken Claude button on my login page during testing?** A teammate warned me about this before our connector sign-up deploy.

**Answer:** It happens when **Who can link**, on the OAuth app's **Settings** tab in the Claude Console, reads **Test users only** and the button is shown to all visitors. Everyone on the login page then sees a Claude sign-in button that fails for them.

With that setting, finish three tasks before deploying. Put the test account's email address on the **Test users** list. Display the button only to your test users, for example by checking a cookie. Then confirm that the login page recognizes the test browser as a tester's. Signing in with Claude is in beta, so behavior can change.